# Troubleshooting guide for setting up the knowledge-wiki quickstart

These entries follow skill.md, the setup file of the knowledge-wiki quickstart in anthropics/claude-quickstarts, which builds a document wiki on Claude Managed Agents (beta).

**A permission error comes back from `client.beta.memory_stores.create` or `client.beta.agents.create`.** Take it to your organization's admin with two questions: was Managed Agents turned off, and was the key restricted?

**An older SDK may have survived the install.** Running `pip install -r requirements.txt` should leave the `anthropic` package in the pinned range `>=2.0.0,<3`. Check the version, and run the second command if the output is under 2.0:

```bash
python3 -c "import anthropic; print(anthropic.__version__)"
pip install -U "anthropic>=2.0.0,<3"
```

**You logged in with the ant CLI, yet the profile seems to be ignored.** Look for a leftover `ANTHROPIC_API_KEY`. A stale exported key shadows the profile with no message, which is why the two should not be set together. The key also beats `ANTHROPIC_AUTH_TOKEN`, a case in which the SDK logs a warning and uses the key. `ant auth status` reports which credential was chosen.

**The SEC throttles or refuses the downloads.** See whether `EDGAR_USER_AGENT` is set. SEC policy is the reason it is required, and in its absence the scripts send a placeholder contact.

```bash
export EDGAR_USER_AGENT="your-name your-email"
```

**`fetch_data_room.py` stops after you change tiers.** A tier is one of the quickstart's selections of filings, fetched with a command such as `python3 fetch_data_room.py --tier=core`. The script halts if `data_room/docs` still holds another tier's `.txt` files, one per document. Empty the folder before fetching the new tier, since the build takes in everything there.